**Everyone told me the context window is the big bottleneck in Claude Code and that I need to ration it constantly. Still true?**

That advice has aged out. Claude Code compacts your conversation automatically before the context window fills, and on most current Claude models this compaction happens near 400K tokens. Running out of context is rare as a result, so aggressive management isn't needed.

One habit is still worth keeping: run `/clear`, which starts the conversation over, between tasks. The reason is no longer fear of hitting the limit. A focused context gets you better answers and costs less than one that carries an unrelated earlier task along.